An admin for a customer support chatbot at an electronics retailer has just saved a Claude workspace with the company's own bucket selected. He wants evidence that the save worked and that his team is now the reviewer.

With customer-owned storage in Enterprise Frontier Safeguards (EFS, in beta), saving in the Claude Console turns Anthropic Human Review off, and that can take up to 2 hours. To check the save, go to the Workspaces page and look at the workspace's side panel. **Case review by** should read **My organization**.

If it reads anything else, open the workspace on the Data retention page and click **Save** again, even with nothing changed. If he can't save, or the field still doesn't read **My organization**, he should contact his Anthropic account team before sending real traffic through the workspace.